Managing files and folders by describing the task in ordinary language is the purpose of one connector in the Claude marketplace. An AI assistant receives the request in natural language and carries it out on files and folders stored in WorkDrive. The server that makes this possible is the Zoho WorkDrive MCP Server, and the marketplace lists it under the name Zoho WorkDrive.